**Q: I got Claude talking to Blender last week and it was great. Today I opened Blender again and Claude can't reach my scene. Do I have to redo the whole installation?**

No reinstall is needed on that account. Setting up Claude's Blender connector has two parts that you do once: adding the Blender connector in Claude Desktop, and installing an add-on inside Blender so the two programs can communicate. The step that repeats is starting the connection, which you do from inside Blender each time you work. If you skipped that today, open your project, go to Edit > Preferences > Add-ons, find the BlenderMCP tab, and enable it or click 'start MCP server'.